Running in Kubernetes does not make the cluster the issuer of a pod's JWT-SVID. With Idira Secure Workload Access (SWA), it is SWA that issues this SPIFFE identity token, so the federation rule used to reach the Claude API needs an issuer registered with the SWA issuer URL. Verify this first, and investigate key rotation and caching if the URL was right all along. These steps address the Workload Identity Federation failure that the Claude Console reports as `jwt_kid_not_in_jwks`.